An async tool call that is unfinished when a Claude API message thread compacts means postponing the new thread. Detect it in your locally kept messages, the trigger-reaching request included: the call's newest `tool_result` shows `status: "running"`. In that case, omit `thread` for a while, keep the beta `compact_20260112` edit, and send the earlier messages followed by the summary block. Return to threads only when a subsequent compaction yields a summary with no call running; that later `compaction` block becomes the start of the new thread.